Tomasz maintains an inventory tool. His agent is told in the prompt to "answer in JSON," and he wrote a loop that checks the reply for missing fields and asks again when something is off. The loop has grown messy, and he wonders whether he has to keep it.

The Claude Agent SDK does this work through structured outputs. Tomasz supplies a JSON Schema, a description of the fields and types he expects. The SDK then validates the agent's output against that schema, and when the output doesn't match, the SDK re-prompts the agent on its own.

Retries are not unlimited. If the output has still not passed validation when the retry limit is reached, Tomasz gets an error result, such as `error_max_structured_output_retries`, in place of structured data. His code therefore still needs a path for that failure, even though the hand-written checking loop can go.